`client.files.upload()` is the Python SDK call that sends a local file to the Files API so that a Claude Managed Agents session (beta) can use it. It takes the file through the `file` argument and returns an object whose `id` identifies the upload. That `file.id` value is what you supply as `file_id` when mounting the file in the session's sandbox.

```python
file = client.files.upload(file=Path("data.csv"))
print(f"File ID: {file.id}")
```